A toy maker's developer wrote "$0" next to safeguards in the cost sheet for an internal design-brief assistant, and he is now choosing a bucket region purely by habit. The zero is right for only one vendor.

Anthropic doesn't charge for Enterprise Frontier Safeguards (EFS), which is in beta on Claude Models on Google Cloud (Anthropic managed). EFS does need the company's own Google Cloud Storage bucket, and the cloud provider bills for storage, reads, writes and key operations, plus any applicable network transfer. Location deserves a look, because Anthropic reads and writes the bucket from its own regions, which can affect network transfer costs. His sheet should carry separate cloud lines for each of those items. He should also choose the cloud account and a supported region for the bucket before setup starts.